Tomás is writing a thin HTTP wrapper for his team's Claude API calls and needs to know which headers to allow on the request that looks up a memory reorganization job.

That request is Get a Dream, `GET /v1/dreams/{dream_id}`. A dream is an asynchronous job that reads a memory store and past sessions and writes a reorganized version of the store. The endpoint accepts three optional headers: `anthropic-version` (a string), `anthropic-beta` (an array of beta values) and `anthropic-workspace-id` (a string). Anthropic's example requests send these two values:

```
anthropic-version: 2026-10-21
anthropic-beta: dreaming-2026-04-21
```

The example for Claude Platform on AWS also sends `anthropic-workspace-id`, while the example for `api.anthropic.com` omits it and authenticates with `Authorization: Bearer $ANTHROPIC_API_KEY`. Because the Dreams API is in research preview, request shapes may change without the deprecation period given to stable endpoints.